**400 vs. 413 on Claude Managed Agents session creation with attached files: which limit triggers which?**

The count limit gives 400 and the size limit gives 413. In Claude Managed Agents (beta), a session create request may carry at most 100 file-sourced `document` content blocks in `initial_events`, the events sent to the session at creation. More than 100 returns status 400. The count runs across the whole list rather than per event, so three `user.message` events with 40 such blocks each add up to 120 and are rejected.

Status 413 concerns the request body: it is returned when the body is over 32 MB. The two checks are separate conditions, so a request with only a few `document` blocks still fails with 413 if its body exceeds that size.